A developer building an internal operations console for a logistics company wants each incoming line of agent activity routed to the right panel: conversation, status bar, timing chart or workflow tracker. Her first draft is one long chain of string comparisons.

Claude Managed Agents names the events that a session sends in dot notation, grouped by namespace, so the prefix is enough for routing. `agent.*` events cover agent output and tool activity, such as `agent.message` and `agent.tool_use`. `session.*` events cover session and thread state, updates, usage and errors. `span.*` events mark model requests and outcome evaluation. `workflow_run.*` events follow workflow runs.

In Python, given the type string:

```python
def panel_for(event_type: str) -> str:
    return event_type.split(".")[0]
```

The stream also echoes `user.*` events that the client sent. The stream-only previews `event_start` and `event_delta` are the one exception to the `{domain}.{action}` convention.